# Code review: project cleanup script (Compliance API, bash)

The script under review removes claude.ai projects for a Claude Enterprise organization.

```bash
# 1. find chats in a classic project
curl -sS -G "https://api.anthropic.com/v1/compliance/apps/chats" \
  --data-urlencode "project_ids[]=$PROJECT_ID" \
  -H "x-api-key: $ANTHROPIC_COMPLIANCE_ACCESS_KEY" \
  -H "anthropic-version: 2026-10-21"
# 2. delete each chat
curl -sS -X DELETE "https://api.anthropic.com/v1/compliance/apps/chats/$CHAT_ID" \
  -H "x-api-key: $ANTHROPIC_COMPLIANCE_ACCESS_KEY" \
  -H "anthropic-version: 2026-10-21"
# 3. TODO: Get chat messages, collect generated file IDs
# 4. TODO: Delete project; for new-experience projects, any 404
#    from Get project details = success
```

**Overall order.** Clearing chats first is right for a classic project, the kind that bundles chats. With chats attached, Delete project answers 409 with `invalid_request_error`, saying the project "cannot be deleted as it has chats attached to it." Chats worth keeping can be moved out in claude.ai instead of deleted.

**Step 1.** `project_ids[]` needs at least one `user_ids[]` value. Add `--data-urlencode "user_ids[]=$USER_ID"`, with IDs taken from List organization users.

**Step 3.** Move this above step 2. Get chat messages stops returning the IDs once the chat is deleted, and no endpoint lists remaining files by chat. Gather `claude_file_` IDs from `generated_files` and from `files` on assistant messages, and do not treat the set as complete.

**Step 4.** For a project in the new projects experience (`is_coordinated: true`), a 200 from the delete is confirmation. Otherwise, Get project details needs a key with the read scope that covers the project's organization. A 404 usually means gone only if a read such as List projects showed the project just before the delete. Log other 404s and 403s as unknown, and a returned project as not yet deleted.